Management at a textile manufacturer decided that its defect-report assistant will use Claude through Microsoft Foundry. Developer Aurelio, who prototyped it with a terminal sign-in, opens the Claude Console to work out which credential production should carry.

He is looking in the wrong place. When code reaches Claude through a cloud platform, it authenticates with that platform's own credentials. This holds for Claude in Microsoft Foundry, Claude Platform on AWS, Claude Models on Google Cloud, and both Amazon Bedrock offerings: Claude in Amazon Bedrock (`bedrock-mantle`) and Claude on Amazon Bedrock (`bedrock-runtime`).

CLI sign-in, Workload Identity Federation, App Attest, and Developer API keys are meant for accounts and organizations in the Claude Console at `platform.claude.com`. For the production assistant, Aurelio follows the Claude in Microsoft Foundry guidance and uses that platform's credentials.